A semiconductor analyst sees that one of her companies reported before the bell, and she needs a fast, structured reaction. Step 3 of the morning-note skill, Quick Takes on Earnings, applies when a coverage company has reported. The skill is in the earnings-reviewer plugin of Anthropic's anthropics/financial-services repository. Claude is told to fill in this table:

```
| Metric | Consensus | Actual | Beat/Miss |
|---|---|---|---|
| Revenue | | | |
| EPS | | | |
| [Key metric] | | | |
| Guidance | | | |
```

"Our Take" follows, 2-3 sentences on whether the result is good or bad for the stock and whether it changes the thesis. "Action" closes the reaction by addressing whether to maintain, upgrade or downgrade the rating and whether to adjust the price target.